After an app update, Mei, a data engineer, starts a session from Claude Desktop while logged in to her company's claude.ai organization. The plugins and model that this organization used to supply are missing, yet its restrictions still hold.

Her computer's managed settings include `allowedAdminConsoleOrgUUIDs`, which names the company's Enterprise Admin Console organization on computers that need an API key. The claude.ai organization isn't in that list. On such a computer, standard Claude Desktop 19.9903.0 and later limit the server-managed settings of an unlisted organization for the sessions that the app starts. Those sessions get the restrictions in that organization's settings, but not its environment variables, OpenTelemetry collector, plugins, or model.

Mei's admin should add the claude.ai organization's ID to the `allowedAdminConsoleOrgUUIDs` array next to the console organization's ID. Ideally that happens before developers update to 19.9903.0.